A bracket designer asked for alternatives that changed the wall thickness, the ribs and the hole layout. Reading the results, she sees no designs with different holes and wonders whether her request was ignored.

In Anthropic's claude-for-manufacturing plugin, the answer is in the variant manifest that the `design-space-explore` skill emits, inside the `parametric_check` object that records the check run on the model before generation. The contract calls `requested_not_driving` the field that matters there. It lists parameters the engineer wanted to vary that are not actually driving dimensions in the model.

```yaml
parametric_check:
  ran: true
  driving_parameters: ["wall_thickness", "rib_count", "fillet_radius"]
  requested_not_driving: ["hole_pattern"]
  external_references_present: false
```

With `hole_pattern` listed, she knows those variants could not be generated. The contract requires the manifest to say which parameters were affected rather than silently producing fewer rows.